**How to create a Managed Agents vault credential on Claude Platform on AWS**

Vault credentials belong to the Managed Agents beta. A vault holds credentials, such as a bearer token for an MCP (Model Context Protocol) server. These steps create one with curl on Claude Platform on AWS.

1. **Put the region in the hostname.** The POST goes to `https://aws-external-anthropic.$AWS_REGION.api.aws/v1/vaults/$VAULT_ID/credentials`.
2. **Sign the request with AWS SigV4.** This takes the place of an Anthropic API key. Pass `--aws-sigv4 "aws:amz:$AWS_REGION:aws-external-anthropic"`, supply the key pair through `--user`, and send the session token in the `x-amz-security-token` header.
3. **Name the workspace in a header.** Set `anthropic-workspace-id` to the value of `$ANTHROPIC_AWS_WORKSPACE_ID`.
4. **Send the request.**

```bash
curl https://aws-external-anthropic.$AWS_REGION.api.aws/v1/vaults/$VAULT_ID/credentials \
    -H 'Content-Type: application/json' \
    -H 'anthropic-version: 2026-10-21' \
    -H 'anthropic-beta: managed-agents-2026-04-01' \
    --aws-sigv4 "aws:amz:$AWS_REGION:aws-external-anthropic" \
    --user "$AWS_ACCESS_KEY_ID:$AWS_SECRET_ACCESS_KEY" \
    -H "x-amz-security-token: $AWS_SESSION_TOKEN" \
    -H "anthropic-workspace-id: $ANTHROPIC_AWS_WORKSPACE_ID" \
    -d '{
          "auth": {
            "token": "bearer_exampletoken",
            "mcp_server_url": "https://example-server.modelcontextprotocol.io/sse",
            "type": "static_bearer"
          },
          "display_name": "Example credential",
          "metadata": {
            "environment": "production"
          }
        }'
```

`$AWS_REGION` appears twice, once in the host and once in the signing string.

5. **Read the identifiers in the result.** Create a Credential returns an object whose `type` is `"vault_credential"`. Its own `id` begins with `vcrd_`, as in `vcrd_011CZkZEMt8gZan2iYPQfSkw`. The `vault_id` field points to the vault that holds it, and a sample vault ID is `vlt_011CZkZDLs7fYzm1hXNPeRjv`, with a `vlt_` prefix.